Every end customer in one Google Cloud project, and not only a chosen few, can receive zero data retention (ZDR) when two conditions meet on Claude Models on Google Cloud (Google managed). The platform's company has accepted ZDR terms, and the project has been linked to Anthropic for user profiles. Since the platform can't unlink the project on its own, it should weigh this effect before it creates the link in the Verification Portal.